Stray characters inside a Base64 wrapper make an MCP request fail; the server does not fall back to reading the value literally. With the header value `=?base64?SGVs!!!bG8=?=`, the `!!!` is not valid Base64, so the server is obliged to refuse the request with status 400 and error code `-32020` under the current specification. A proxy or load balancer has the option of refusing it with a 400. That error code is `HeaderMismatch`, originally numbered `-32001` in SEP-2243, the Streamable HTTP header proposal created on 2026-02-04.